A 3D-print farm runs its job scheduler in Rust. The engineer wants Claude to call a function that fetches printer logs, and she wants to trim each log before Claude reads it. She has seen a colleague's Ruby script in which the SDK ran the functions and sent their output back automatically.

That convenience is the tool runner, a beta helper that runs tools when Claude calls them, handles the request/response cycle and manages conversation state. It is available in the Python, TypeScript, C#, Go, Java, PHP and Ruby SDKs for the Claude API. The Rust SDK doesn't have one.

Her scheduler therefore uses the manual tool-use loop, in which the application handles tool calls, tool results and the conversation itself. Trimming the logs is a step in her own Rust code, done before the result goes back to Claude.